The setup checklist for a university system's budget tool says, "Step one: open the Claude Console and select the top-level organization." The developer following it gets stuck immediately, because the system's top-level Claude Enterprise organization is nowhere in the list.

Nothing is broken. A Claude Enterprise parent organization does not show up in Claude Console at all, and it carries no Admin API keys. The checklist describes a route that does not exist for this kind of organization.

For a Claude Enterprise parent organization, the Analytics API key is the single path to usage and cost data. The developer rewrites step one to call for that key and points the budget tool at the Usage and Cost Analytics API (beta). The legacy Usage and Cost API is not offered to Claude Enterprise organizations.